**Q: I'm new to Anthropic's privacy-legal plugin. If one of its skills opens the Privacy Currency Watch and the file is out of date, what is it supposed to do?**

The Privacy Currency Watch (`references/currency-watch.md`, in the claude-for-legal repository) tells any skill that reads it to check the last-verified date first. The file counts as stale when that date is more than 90 days old. In that case the skill is instructed to say: "The currency watch was last verified [date] — [N] months ago. I'm using it as a checklist of areas to search, not as a source of current status." The skill therefore reports both the date and the age in months, and treats the entries as topics to research instead of as statements of current law.